**A kiln guide labeled with only half the story**

A pottery studio's booking app, running on `claude-sonnet-5-5`, includes a folder of firing instructions whose summary line reads "Kiln schedules for stoneware and porcelain." The developer wonders whether a member asking why a glaze cracked will ever reach that folder.

The folder is an Agent Skill, a package of instructions and resources that Claude uses when it is relevant. `claude-sonnet-5-5` decides whether to trigger it by matching the request against the `description` field in the Skill's YAML frontmatter. That field must say both what the Skill does and when to use it, and the studio's line covers only the subject. A fuller version names the occasions too:

```yaml
---
name: kiln-firing
description: Plan firing schedules and diagnose glaze faults for stoneware and porcelain. Use when the user mentions kilns, firing, glazes, or cracked pieces.
---
```